**Q: Can I scope `roles/claude.user` to a single workspace? Contractors should reach only their own workspace in Claude Models on Google Cloud (Anthropic managed).**

No. IAM roles for Claude Models on Google Cloud (Anthropic managed) are granted on the Google Cloud project, so a role covers every workspace in that project. A contractor who holds `roles/claude.user` can send messages and create or change workspace resources in all of the project's workspaces, including the ones your own staff use.

Separate access calls for separate projects. Give the contractor team its own Google Cloud project and grant their role there. That project will have its own Anthropic organization, so you repeat the account setup in it, starting from step 2, which enables the two required services.